**`unauthorized_client`: usually fixable, with one exception**

`unauthorized_client` on a customer token refresh in Linked billing (Claude Platform OAuth, beta) generally has a cause you can correct, and the response's `error_description` usually names it. Examples are a missing default workspace and `offline_access` no longer being on your app. Fix the cause and send the refresh token to `auth.claude.com` again. The exception is an operator service account that was changed or archived. Every refresh of a working token then gets `unauthorized_client`, and sending again can't help.